The `enforcement` field tells a caller of the Claude Admin API's IP allowlist feature (beta) whether the allowlist is off or on. Off looks like `{ "type": "disabled" }`. On carries an extra object:

```json
{
  "type": "enabled",
  "admin_access": { "type": "any_address" }
}
```

`admin_access` shows where the people who manage the allowlist can open the settings page to fix a bad write. It is worth checking for a way back in before the first write.